**I read plugin commands before I install them. Which tools does the Ralph Loop cancel command list, and how broad are they?**

There are three, and each is tied to the same file, `.claude/ralph-loop.local.md`, which marks an active loop. They appear under `allowed-tools` in the frontmatter (the settings block at the top of the file) of `cancel-ralph.md`, part of the Ralph Loop plugin for Claude Code in anthropics/claude-plugins-official:

```yaml
---
description: "Cancel active Ralph Loop"
allowed-tools: ["Bash(test -f .claude/ralph-loop.local.md:*)", "Bash(rm .claude/ralph-loop.local.md)", "Read(.claude/ralph-loop.local.md)"]
hide-from-slash-command-tool: "true"
---
```

The first entry covers the Bash test for whether the file exists, the second covers removing it with `rm`, and the third covers reading it. These match the actions that the command performs when it cancels a loop. The frontmatter also sets `hide-from-slash-command-tool` to `"true"`.